**Claude Tag API: changing a bundle's repos and plugins from a script?**

*Claude Enterprise org. I want to script which GitHub repositories and plugins an Access bundle has. Possible?*

It has been possible since December 3, 2026. The Claude Tag API has endpoints that read the GitHub repositories in an Access bundle and replace them, and it offers the same two operations for the bundle's plugins. These endpoints are in beta for Claude Enterprise organizations, so your requests need the beta header `experimental-claude-tag-2026-10-21`. The two operations are read and replace, which lets a script look at what the bundle holds now and then swap in the repositories or plugins you want.